**How to finish setting up Enterprise Frontier Safeguards for an internal organization**

Enterprise Frontier Safeguards (EFS) is a beta feature. A company that serves Claude to its own customers and offers them EFS can extend it to its internal organization, the separate organization that holds its staff's use of Claude. These steps cover the end of that process on Claude Platform, after the internal organization has been created or linked and any copy of Legacy zero data retention (Legacy ZDR) has turned on.

1. Set up EFS in a new workspace inside the internal organization. If the organization turns out to have no access to EFS, look for your case under "Accept the terms."
2. If you created the internal organization in the Verification Portal, give it its own credits or a contract. It can't send requests without one of them.
3. If your company also uses US-only inference, confirm that every workspace in the internal organization has that setting before any request goes out.
4. Verify the result by working through "Check your setup," the procedure in the EFS setup guide.

Two companion guides support this work. "Set up your organization" is written for companies that serve Claude to customers, and it handles three items a single time: the terms, the bucket, and the workspaces. "Troubleshooting," the EFS guide for platforms, is the place to go when a change is refused, a control is missing, or an error code comes back.